**A plugin I installed from a marketplace is stuck on an old version in the desktop app. How do I force Claude Code to get the new one?**

As long as the plugin isn't on your claude.ai account, update it from a terminal opened in the session's folder. If the machine has no `claude` command, install Claude Code first.

Run `claude plugin list` to find the plugin's name and its scopes. Then update it once for each scope, for example:

```shell
claude plugin update formatter@my-marketplace --scope project
```

Finish by starting a new session in the desktop app, which loads the new version. For an SSH session, do the terminal steps on both the SSH host and your own computer, since the plugin can be on either.